A data analyst at a museum, Yusuf, asks a colleague why nobody on their Team plan has Claude clicking and typing in desktop apps yet, and who could change that.

The explanation is the default setting. Computer use in Claude Code, which lets a user direct Claude to click and type in desktop apps the user approves, is off by default for Team and Enterprise organizations. Turning it on is the job of the organization's Owners and Primary Owners, who do so in Organization settings > Capabilities. Yusuf's next step is to ask someone at the museum who holds one of those two roles to open that settings page and enable computer use. Availability matters too: Anthropic's December 4, 2026 announcement described the feature as a beta rolling out gradually to eligible Team and Enterprise organizations.